The per-routine token is the credential for the Claude Code routine fire endpoint, the experimental HTTP API that starts a saved routine. It is created in the Claude Code web UI, begins with `sk-ant-oat01-`, and is sent as `Authorization: Bearer <token>`. Its scope is one routine only, and it grants no read access. Claude Platform credentials, meaning an access token or a Developer API key, are not used here; those are scoped to a workspace or organization. Token semantics might change while the API is experimental.